**`values.yaml` and `values.schema.json` in cma-sandboxes**

`values.yaml` in the `cma-sandboxes` Helm chart (anthropics/anthropic-cli, `sandboxes/kubernetes/chart`) documents every setting that the chart has, so it is the place to look up a value such as `platform` or `image.tag`. Its companion, `values.schema.json`, checks the keys you supply and refuses one that is misspelled. The first file explains the settings, and the second rejects typos in their names.